**`apiCallWithBackoff`**

`apiCallWithBackoff(url, options, maxRetries = 3)` is an example function in the common-errors reference of the partner-built Zoom plugin for Claude. On a 429 from the Zoom REST API it waits the number of seconds in the `Retry-After` header, or `Math.pow(2, attempt)` seconds when the header is absent, and retries. When attempts run out it throws "Max retries exceeded".

```javascript
async function apiCallWithBackoff(url, options, maxRetries = 3) {
  for (let attempt = 1; attempt <= maxRetries; attempt++) {
    const response = await fetch(url, options);

    if (response.status === 429) {
      const retryAfter = response.headers.get('Retry-After') || Math.pow(2, attempt);
      console.log(`Rate limited. Retrying after ${retryAfter}s`);
      await sleep(retryAfter * 1000);
      continue;
    }

    return response;
  }

  throw new Error('Max retries exceeded');
}

function sleep(ms) {
  return new Promise(resolve => setTimeout(resolve, ms));
}
```